**Q: I always add `--bare` when running `claude -p` on unknown repos, so nothing from the project applies. That's fully isolated, yes?**

Not fully. Starting Claude Code with `--bare` skips the project's hooks, skills, custom commands, subagents and `.mcp.json` servers.

```bash
claude -p "Explain the build" --bare
```

Some project configuration remains in effect, though: the `env` block in the project's settings files still applies, and so do helpers such as `awsAuthRefresh`. The `apiKeyHelper` setting is handled differently, since under `--bare` Claude Code reads it only from `--settings`. If you want Claude Code to read neither the project's settings files nor its `.mcp.json`, the option for that is `--setting-sources user`.